**Q: We have a shared request builder that adds default fields to everything. Anything it must not add when we ask Claude for an on-demand summary?**

Check whether it injects `context_management`. On the Claude API, the `compaction` field of on-demand compaction (beta `compact-2026-09-04`) and `context_management` must not appear in the same request, so a builder that adds the second one everywhere needs an exception for the summarizing call. In Python, with `body` as the request body:

```python
body.pop("context_management", None)
body["compaction"] = {"type": "summarize"}
```

The compaction request should also leave out `output_config.format`, `stop_sequences`, and a `tool_choice` of type `any` or `tool`, because the API rejects a compaction request that carries them.